**One stored key for both Python scripts and cURL tests**

Someone who alternates between Python code and terminal requests while building Voyage AI embeddings can enter the MongoDB Atlas model API key once and have both tools use it. Python's `voyageai` client finds the key without being told:

```python
import voyageai

vo = voyageai.Client()
# or pass the key explicitly:
# vo = voyageai.Client(api_key="<your model API key>")
```

cURL commands reach the same value through shell expansion, written `$VOYAGE_API_KEY`. The setting behind both is an environment variable, defined with `export VOYAGE_API_KEY="<your model API key>"`. It is optional for Python, where the `api_key` argument shown in the comment does the same job.